**Where files live with Claude's file transfers**

File transfers with connectors (beta) store files according to where you work. Files you attach or save in a Claude chat or cloud session stay with that chat or session. They are retained and deleted under Anthropic's data retention practices for consumer plans or for Team and Enterprise plans. Files that Claude Code saves to your computer are stored on your computer.